"Cannot find symbol" is the compiler's reply when a developer of a bird-watching journal types `Model.builder()` and then `ContentBlockParam.builder()` in her Java project. She assumed that every class in the Anthropic Java SDK is constructed the way request objects are.

Two kinds of class work differently, and neither has a builder or a `toBuilder()` method. A union, such as `ContentBlockParam`, is created by calling one of its static methods, for example `ContentBlockParam.ofText()`. An enum-like class, such as `Model`, is used through its constants:

```java
MessageCreateParams params = MessageCreateParams.builder()
    .maxTokens(1024L)
    .addUserMessage("Turn these sightings into a journal entry")
    .model(Model.CLAUDE_OPUS_5_6)
    .build();
```

When the value she needs has no constant, the enum-like class's `of()` method creates it. For a model without a constant, that is `Model.of()`.